**Q: My app is pinned to Anthropic Ruby SDK 1.67.0. How far must I upgrade for the SDK to include Opus 5.5, Sonnet 5.5 or the 5.1 Fable and Mythos models?**

Those models arrived in three separate releases of anthropic-sdk-ruby:

- Version 1.68.0 (2026-09-01) added support for `claude-fable-5-1` and `claude-mythos-5-1`.
- Version 1.73.0 (2026-09-22) added support for `claude-opus-5-5`.
- Version 1.74.0 (2026-09-28) added `claude-sonnet-5-5`.

One step up to 1.68.0 covers Fable 5.1 and Mythos 5.1. Opus 5.5 came with 1.73.0, and 1.74.0 was the first release that included all four, since `claude-sonnet-5-5` was the last of them to be added.